**We only have a handful of handwritten test cases for our agent. Where are we supposed to get a realistic test set from?**

Look at how your business already records its work. Anthropic's article "Don't let infrastructure slow down your agent build" (Alexander Bricken, December 14, 2026) says building a test set often means discovering the process that already captures inputs and outputs. In its hypothetical accounts payable example, an invoice exception arrives, a person investigates it, and the chosen resolution is saved in the same system. Every closed case therefore holds an input and a human decision. A frozen copy captures both, so ground truth exists before the agent does, and a few handwritten cases grow into a representative sample without a redesign. Without that copy, the operations team has to recreate it by hand.